# Maintenance checklist for GitHub content in a Claude project

A Claude project is a workspace in which a set of chats share background documents, held in its project knowledge. After the GitHub integration has added a repository there, four matters deserve periodic attention.

**1. Is the code current?** Select **Sync now** on the repository in project knowledge to fetch the latest changes. The two moments when syncing matters most are before a new analysis and after major changes to the repository.

**2. Is Claude reading the right files?** The selection made when the repository was added can be revised:

1. Open the project.
2. Select the repository in project knowledge.
3. Select the files and folders Claude should read.
4. Select **Update**.

**Sync now** and **Update** do different jobs. The first pulls in the repository's newest changes, and the second applies a new choice of files and folders.

**3. Does everything fit?** More than one repository can be added to a project for broader context. The limit is Claude's context window, which has to hold all of the selected content. Revising the file selection of an existing repository changes how much content is selected.

**4. Do you still have access?** Someone who loses access to a repository can't view its contents any longer in projects where it was added. Claude removes the repository preview in that case, while the conversation history is kept.